**Glossary: Terms for Judging Whether a Claude App's Eval Is Ready to Climb**

Hill-climbing improves a Claude-powered app by running a fixed eval, changing the code and running it again. These terms describe the checks made on the baseline (the starting run) before round 1.

**Noise floor.** Take the paired-difference confidence interval on the target metric and halve its width. Compute it at the current n × R (cases times reps), using the rep count the baseline really ran with.

**Headroom.** The ceiling minus the baseline score. If the noise floor is bigger than this gap, the loop cannot show a real in-scope win, however good the edits are.

**Smallest improvement worth acting on.** The least gain that would lead the developer to act. A noise floor above it means a useful win is undetectable. The remedies are more reps, more cases or a finer-grained metric, and they belong before the first round, not after five fruitless ones.

**Wiring probe.** A one-off test that the mechanism behind the score takes effect end-to-end. For a memory store the agent writes to, the probe writes a value and reads it back through the path the eval itself uses. No score is trusted until it passes.

**Zero-score triage.** The sorting of every baseline case that scored zero into one of two classes: harness error or grader verdict. The evidence is the per-case error field or the errors sidecar, whichever the runner uses to record failures. Unlike the grading spot-check, which samples a handful of low scorers, triage skips no zero.

**Scored denominator.** The set of cases that count toward the score. Cases triaged as harness errors come out of it before round 1.